**Q: With `CARGO_HOME` set to my read-only `.cargo`, cargo in srt on Windows can't fetch crates. Wouldn't an empty writable cache in the sandbox fix that?**

It would be no better, according to the README of the Anthropic Sandbox Runtime (srt). Cargo's downloads use the Windows TLS stack, which does not work under the sandbox token, so an empty writable cache in the sandbox account's own profile would not help.

The README calls the read-only arrangement in the Windows alpha "the intended trade". With `CARGO_HOME` pointing at your real directory, cargo builds from what is already cached there (`--offline`), but it cannot add to the registry cache or install binaries from inside the sandbox.